**Q: Just checking before I wrap up an engagement: closing a matter in the privacy-legal plugin keeps the files rather than wiping them, correct?**

Correct. In the matter-workspace skill of Anthropic's claude-for-legal repository, `/privacy-legal:matter-workspace close <slug>` archives a matter and never deletes it. The subcommand logs the close date in the matter's `history.md`, its dated event log, and moves the folder from `matters/<slug>/` to `matters/_archived/<slug>/` under `~/.claude/plugins/config/claude-for-legal/privacy-legal/`. The skill's own wording is "Archiving is not deletion — closed matters remain readable for retention/conflicts purposes." After the move, the matter can still be read, but it no longer counts as active.